A system prompt that opens with an interpolated timestamp defeats caching for whatever follows in a Claude API request, including the remaining instructions and the `messages`. That holds regardless of where `cache_control` markers sit, because the bytes ahead of them differ each time the timestamp does. The mistake is one of physical position. Prompt caching needs stable content placed before volatile content in the rendered prompt, and checking for this is part of optimizing existing code.